Every call that Claude makes to a retailer's inventory API is suddenly refused, whichever endpoint the store operations manager asks for. Each reply is HTTP 403: "request blocked: this credential's allowed hosts include its own token endpoint; an admin must remove the token endpoint's host from the allowed hosts".

The retailer uses an authorization server connection in Claude Tag's federated agent access. The server's token endpoint issues an access token, and the allowed hosts say where that token may go. This error means the allowed hosts cover the token endpoint's own host, for example `*.example.com` covering `auth.example.com`, and the connection lists no allowed API paths. The access token must never be sent back to the server that issued it, so every request with this connection is refused until an admin fixes it. The manager passes the message to an admin.